**Moving Claude Desktop on 3P from Agent Platform to the Anthropic-managed service**

Switching Claude Desktop on 3P from Google Cloud's Agent Platform (the Google-managed service formerly called Vertex AI) to Claude Models on Google Cloud (Anthropic managed), where Anthropic runs the Claude API and Google Cloud handles billing, calls for a freshly written configuration. Its model IDs follow the Claude API, for example `claude-sonnet-5-5`. Some key names will look familiar, since both providers use the same names for the OAuth client and credentials file settings: `inferenceVertexOAuthClientId`, `inferenceVertexOAuthClientSecret` and `inferenceVertexCredentialsFile`.